**Why would one trailing text block close Claude's turn?**

*I assumed the API only checks that every tool call got its result. Mine all did, yet adding a line of text underneath gets the request rejected.*

Matching the IDs isn't the whole check. The Claude API treats any block that follows the `tool_result` blocks, text included, as a signal that the assistant turn is over.

That matters when Claude directly called a server tool such as `web_fetch` in the same batch as your client tool. The API deferred that server tool until your results came back. If the turn is declared finished, the deferred call is left unresolved, and the request fails with a 400 `invalid_request_error`. Send only the results so that the turn stays open and the fetch can run, then add your text in a later user message.